**Gusto, QuickBooks Payroll and Spreadsheet Upload Compared in payroll-prep**

Anthropic's Small Business plugin has a payroll-prep skill that can take timesheet data from three places.

| Path | Standing in the skill | What Claude is told to gather |
|---|---|---|
| Gusto | Connected path, gated by a blockers check | Blockers first, then employees and pay schedules, then the remaining inputs |
| QuickBooks Payroll | Equal footing with Gusto, not a lesser path | Roster, pay type and rate with its frequency, employment status, PTO (paid time off) policy balances, pay schedule and frequency, last completed run |
| Spreadsheet upload | Fallback, and a common one | Any reasonable layout, mapped to expected columns |

On Gusto, `list_payroll_blockers` is called ahead of everything else, and blockers are translated into plain English because they determine whether the run stages in Gusto or ships as a run sheet. An error on that call, or an empty `list_employees` or `list_pay_schedules` for a company that reports a headcount, ends the Gusto path. Claude is to say so, and the run sheet becomes the outcome.

QuickBooks run detail carries each employee's gross pay, hours and the origin of those hours, which lets a timesheet-sourced entry be told apart from a manual one.

Uploads suit small crews that track time on paper, a shared sheet or a photo of a whiteboard. The expected columns, however they are named, cover employee name or ID, date, time in and out, break minutes or a flag that breaks are already deducted, hours if totaled, job, class or cost code if tracked, and pay type (regular, PTO, holiday, unpaid).

One rule spans both payroll systems: rates come from the payroll record and never from the timesheet. In the skill's words, a rate written on a paper timesheet "is a note, not a record."